A retired bus driver likes the idea of asking Claude about his spending but refuses to type his bank password into a chat box.

With Personal Finance in Claude (in beta on Pro, Max, and Ultra plans, US only), he doesn't have to. The feature connects to banks through Plaid, a network that connects apps to banks. He signs in to his bank through Plaid, so Claude doesn't ask for or see the password. By connecting Plaid he gives permission to share certain data with Claude, such as account names, balances, and transactions for the accounts he chooses.

If he changes his mind, there are two ways to cut off access. He can unlink the bank, and Claude stops reading it, or he can disconnect Claude at my.plaid.com, Plaid's own site for connections.